**Q: How can I see what configuration Claude Desktop actually read on a device we set up for Claude for Government?**

Generate a diagnostic report. From **Help**, choose **Troubleshooting**, then **Generate Diagnostic Report**, and click **Export to file**. Open the saved `.zip` file and find `managed-config.txt`.

That file shows where the configuration was read from and each key's configured or default value, with secret values redacted. Anything the app could not parse is listed under `Parse errors`. If the report contains no `managed-config.txt` at all, no configuration reached the app. The check works on a device configured by hand in the app's configuration window and on one that received a profile from your device management system.